# Code review: handles in an MCP basket server

This review covers a Model Context Protocol (MCP) server built against specification version 2026-07-28. The server authenticates its callers. Its `create_basket` tool returns a handle, meaning a string that later tool calls send back to identify the stored cart. The tool's description reads only "Creates a basket", and its result looks like this:

```json
{
  "content": [{ "type": "text", "text": "Created basket user42-row7" }],
  "structuredContent": { "basket_id": "user42-row7" }
}
```

**The identifier reveals structure.** `user42-row7` exposes a user number and a row number, so it invites callers to parse it or to guess a neighboring value. Replace it with an opaque identifier.

**Authorization is checked only at creation.** The `add_item` tool accepts any `basket_id` that exists. On an authenticated server a handle is a name, not a capability, so the caller's authorization should be validated against the handle on each call. If this server were ever run without authentication, the handle would necessarily be a bearer token. It should then be generated with sufficient entropy, for example as a UUIDv4, and given a bounded lifetime.

**The retention policy is hidden.** Handles outlive any single connection. Put the policy in the creation tool's description, with wording such as "baskets expire after 24 hours of inactivity", so that the model can see it when deciding whether to create state.

**Mandatory duties are incomplete.** The three comments above rest on non-normative design guidance, but this one is a requirement. MCP servers MUST validate every tool input, implement proper access controls, rate limit tool invocations, and sanitize tool outputs. The submitted code has no rate limiting, so that must be added before merge.